**Moving between current code execution versions**

*We're on `code_execution_20250825` in Python and want the newest one. How much of our response parsing needs a rewrite?*

The response format stays put. The Claude API's code execution tool, which runs Bash commands and file operations in a sandboxed container, has three current versions: `code_execution_20250825`, `code_execution_20260120` and `code_execution_20260521`. All three return the same documented response blocks. You switch by editing the tool's `type` string in your request. With the Python SDK:

```python
client = anthropic.Anthropic()

response = client.messages.create(
    model="claude-opus-5-6",
    max_tokens=4096,
    messages=[{"role": "user", "content": "Calculate the square of 4817"}],
    tools=[{"type": "code_execution_20260521", "name": "code_execution"}],
)
```

The exception is the legacy `code_execution_20250522`, which is not one of the three and used a different response type.